**Briefing: link sharing for Claude project threads (beta)**

On November 13, 2026, the Claude changelog published an entry titled "Share project threads by link." It announced that a user can now take a thread from a personal project and share it with other people by link. The entry is labeled Beta and is tagged Feature, Projects and Share.

*Who can share.* Sharing is in beta on the Pro and Max plans, and it applies to threads in a personal project.

*What happens by default.* A thread is not exposed simply because the feature exists. In the changelog's words, "A thread stays private until you share it." The owner's act of sharing is what makes a thread readable by someone else.

*What a viewer gets.* The changelog sets three limits on the person who opens a shared link, called the viewer:

- The viewer must be signed in. Having the link is not enough without signing in.
- Access is read-only. The viewer can only read the thread.
- Attachments are not shown. The viewer can't see them, even though the thread itself is readable.

The entry's one-line summary puts the feature this way: "In beta, you can share a thread from a personal project by link, and signed-in viewers can read it."